A developer who wants to give the model the browser tool family in a Claude Messages API request does not add a separate named tool for each browser member. One object in the `tools` array of the `POST /v1/messages` body declares the family, and that object has no `name`. It may also include `cache_control` and `configs`, both optional. This object is the browser toolset, identified by its type:

```json
{
  "type": "browser_toolset_20260801",
  "configs": {}
}
```